A support-desk prompt told the model to confirm before every refund, and two lines later told it to process every eligible refund immediately. The same prompt asked, on a single line, for a complete recap and for no more than three sentences. Both pairs were active in the prompt at once. They surfaced as "two live contradictions" in an example run of the `prompt-audit` command from the Claude API skill that ships with Claude Code, started with:

```text
/claude-api prompt-audit
```